**Checking whether compaction succeeded in a Claude C# program**

Finding a compaction block in a beta Claude API response does not prove that compaction worked, because a failed attempt leaves the block's content null. With the Anthropic C# SDK and the `compact-2026-01-12` beta, the check has two steps: pick the block out of the `BetaMessage` with `TryPickCompaction`, then test for null. The property under test is `Content` on `BetaCompactionBlock`.

```csharp
foreach (BetaContentBlock block in resp.Content)
{
    if (block.TryPickCompaction(out BetaCompactionBlock? compaction))
    {
        bool succeeded = compaction.Content is not null;
    }
}
```